**The correction procedure for a wrong Claude Enterprise MCP tunnel domain often shows only Helm and Docker Compose. We run Argo CD. Are we unsupported?**

No. An Argo CD install follows the Helm instructions anywhere Argo CD has none of its own, and the same rule covers installs made with `kubectl apply`, including Kustomize.

Argo CD does add preparation before you edit `tunnel.domain` or `tunnel.id`. First switch off automated sync, because it deploys each edit as soon as it is made, and the edited value must stay undeployed until the final stage. Then write down the current value of `setup.skip` and set it to `false`. With that done, have an Owner read the values from the correct tunnel's page in claude.ai and make your edits.